**Do deployments get looser resource rules than sessions? I hoped a Claude Managed Agents deployment could carry a GitHub repo into my self-hosted environment.**

They don't. A deployment that targets a `self_hosted` environment is held to the rule that governs sessions: `memory_store` is the one accepted resource type, while `file` and `github_repository` resources are rejected. Getting the repository into the sandbox remains your orchestrator's task.

If you do want a memory store on such a deployment, skip the Console. Its deployment form doesn't offer memory stores when the target environment is self-hosted, so attach the store through the API or an SDK.